A colleague mentions a Claude Platform capability that would suit a sheet-music practice app, and the developer is about to write a throwaway script to see whether it errors on AWS. The app calls Claude in Amazon Bedrock through `bedrock-mantle`.

Anthropic's documentation answers the question directly. The developer finds the feature in the Features overview, opens that feature's page, and reads its Availability section. There, the `bedrock-mantle` endpoint goes by the name "Amazon Bedrock", so that is the entry to read.

Some features need no lookup. Prompt caching, thinking, tool use, citations, and structured outputs are supported on `bedrock-mantle`, while the Files API, web search, and the Message Batches API are not. The Availability check is for features whose status the developer does not already know.